**Two history edits, time to fix one. How do I pick?** *One strips a reminder, the other trims old tool results. Both break thinking on Claude Fable 5.2.*

Compare how much reasoning each one loses. A preserved-thinking migration on the Claude API puts three numbers on every cause: conversations affected, first-break turn, and reasoning lost, counted in turns. The last of these sets the order, and the report's causes table is captioned "ranked by reasoning lost".

Avoid counting failed requests. A single edit invalidates every `thinking` block after it, and the same stale block fails again on each later request that replays it, so a per-request count overstates the damage. Measure both edits per conversation and see which ranks higher.